Today `result.error.type` takes four values for a failed dynamic workflow run in Claude Managed Agents (beta):

- `timeout_error`: the run's lifetime passed.
- `thread_limit_error`: the run went over its thread limit.
- `program_error`: the workflow failed.
- `unknown_error`: the server couldn't continue the run, the run went over one of the server's further limits on a workflow, or the session terminated on an unrecoverable error.

New values can appear. An unrecognized one is handled as a generic failure, and `result.type` is still `"error"`.